`failed` and `not_attested`, as ratings in the Compliance API's Security posture response, each include a kind of control that the Security posture page labels differently. A failing automatic check with a Completed attestation in effect is rated `failed` but shown as Passed. An `attestation_not_enabled` entry is rated `not_attested` but shown as Descriptive. The first case can push an API-based `failed` count above the page's and the `passed` count below it. The `failed` count also takes in controls attested as Failed (`control_failed`).